**Can the app be saved after its billing account is archived?**

Yes. With its operator service account archived, a Linked billing app has every code exchange (the step that turns a one-time code into a customer connection) refused by `auth.claude.com`, but the refusals last only until the app has a new operator. Check the app's default workspace first: if it is archived too, the Claude Console can't select a replacement account, and the way forward is Anthropic support. In this beta feature, the **Delete app** button that the Console displays after the archive can be left alone.